`claude_artifact_listing_lock_updated` is an activity type in the Claude Compliance API's `GET /v1/compliance/activities` feed. It records an organization admin locking an artifact as unlisted, which prevents the artifact's owner from listing it again, or an admin removing that lock. The lock concerns listing only, so it does not change who can open the artifact.